**Typing indicator hangs longer on some messages**

*Chatty question, sorry! Our chat UI shows dots until the first token arrives. Since adding `fallbacks`, a handful of messages sit on the dots longer, and those are the ones another model answered. Coincidence?*

It fits how server-side fallback works. In this Messages API beta, the requested model gets the request first. If it refuses before producing any output, the API then runs the fallback model, and the time to first byte that your UI waits through includes that declined attempt. One thing can shorten later turns: for about 1 hour, subsequent requests in the same conversation can go straight to the fallback model. This sticky routing skips an attempt that is likely to be declined.